Money leaves a tutoring agency's payment account in two directions: some goes out to independent tutors, and some lands in the agency's own checking account. The office manager needs yearly totals for the tutors alone.

When the account is Stripe, the year-end mode of the tax-season-organizer skill (part of Anthropic's Small Business plugin) separates the two flows. It tells Claude to pull all transfers to external accounts, meaning payouts to contractors, and to exclude Stripe payouts to the business's own bank account.

For each recipient Claude captures three things:

- the recipient name or ID
- the total transferred to that recipient for the year
- the payment description or metadata

The third item is there to confirm that the payments were for services. These totals feed the US 1099 contractor list that year-end mode prepares.